**What's the API call to point a workspace at my activated Cloud Storage bucket? Python, please.**

Update the workspace through the Admin API with `POST /v1/organizations/workspaces/{workspace_id}`. For Enterprise Frontier Safeguards (beta), set `inference_data_privacy.safeguards_storage` to type `external` and pass the ID of your External Storage, Anthropic's record of the bucket. This field corresponds to **Sealed Safety Data storage** in the Claude Console.

```python
client = anthropic.Anthropic()

workspace = client.beta.organization.workspaces.update(
    "wrkspc_01AbCdEfGhJkLmNpQrStUvWx",
    inference_data_privacy={
        "safeguards_storage": {
            "type": "external",
            "external_storage_id": "estrg_01SDCCSbTxrXDpWc1phhtcfK",
        },
        "human_review": {"type": "disabled"},
    },
    betas=["efs-2026-10-01"],
)
```

After a successful call, the External Storage's status changes to `active`. The `human_review` entry is included because attaching alone leaves Anthropic Human Review as it was.